**GoodMem plugin: supported providers**

GoodMem, a Claude marketplace plugin that gives AI agents memory over vector embeddings, works with models from several providers. For embeddings, language models and rerankers, its supported providers include OpenAI, Cohere, Voyage, Google, Jina, Anthropic and Mistral. The plugin's listing names these seven together across the three model types rather than assigning each provider to one type.